A developer who wants an application to offer flight search, recommend tours and activities, show real-time pricing and booking links, or look up airports and cities can build those features on live Amadeus data. Amadeus offers a Claude plugin for this purpose, and its marketplace description claims that no API documentation has to be read beforehand. The plugin is named Amadeus Travel Builder, and it works through the Amadeus Travel Builder APIs.